**`limited` networking and declared MCP servers**

`limited` networking in a Claude Managed Agents environment (the sandbox config) does not admit MCP servers unless told to. If the agent declares MCP servers and the environment grants no access to them, session creation fails with a 400 error naming the blocked hosts. Either of two settings resolves it. One is this flag:

```yaml
allow_mcp_servers: true
```

The other is listing every MCP server domain in `allowed_hosts`.